Changing an inflation assumption, trying another scenario or extending projections further does not require rebuilding a financial model from the beginning. That ongoing adjustment can happen in Claude for Excel, using a spreadsheet that Claude Opus 5.5 produced for download. Such a file might hold tax projections for each year, a withdrawal sequence, a schedule of Roth conversions, Monte Carlo results and inputs that the user can alter.